**Q: Our agents lean on custom tools and a couple of MCP servers. Does that restrict which inference provider we can pick for self-hosted Claude Managed Agents?**

No. Three kinds of tools are available whichever provider answers your server's model calls: custom tools, MCP tools, and the tools your workers run. That covers all five `inference.provider` values: `anthropic`, `bedrock`, `vertex`, `foundry`, and `gateway`.

Other tool features do depend on the provider. `web_search` and `web_fetch` are available only with some providers and gateway formats, and async tools aren't available with `gateway`. Where the web tools are missing, as on `bedrock`, a custom tool or an MCP server is the way to give agents web access.